Cribl's integration uses the Claude Compliance API to ingest audit activity from both Claude Enterprise and Claude Platform into Cribl Stream over HTTPS as a first-class telemetry stream. It pulls user activities including authentication, chat interactions, file uploads, and administrative actions. Teams can then normalize, enrich, mask, and route that data alongside the rest of their observability and security pipelines. For Claude Platform, the Compliance API does not include prompts or model responses.